**Q: Smallest possible Zoom Meeting SDK build: what has to be in it?**

Two parts, according to the Meeting SDK preflight runbook in the partner-built Zoom plugin from Anthropic's knowledge-work-plugins repository. For a Meeting SDK MVP (minimum viable product), it requires a signature endpoint plus a frontend join made through `ZoomMtg` or `ZoomMtgEmbedded`.

The signature endpoint is the server side, where the signature is generated with the SDK Secret. The frontend join uses one of the two web modes: `ZoomMtg` for Web Client View (CDN/global) or `ZoomMtgEmbedded` for Web Component View (npm). The runbook warns against mixing APIs between those modes, so the MVP picks one.